**Worked example: rolling back a bad agent edit in a Managed Agents memory store**

A team runs Claude Managed Agents with a memory store (public beta), a set of text files mounted into each session's container. During one session the agent overwrote `/preferences/formatting.md` with wrong guidance. The team wants the earlier text back and uses the Python SDK, with `mem` referring to that memory.

Recovery is possible because each mutation leaves an immutable snapshot, a memory version with a `memver_` ID, and these accumulate throughout the memory's lifetime. The agent's edit went through the mounted directory rather than the API, but it was still versioned, with `operation` set to `"modified"`.

First, the team prints the history:

```python
for v in client.beta.memory_stores.memory_versions.list(store.id, memory_id=mem.id):
    print(f"{v.id}: {v.operation}")
```

Since the listing is ordered newest-first, the most recent change is at the top and earlier states follow. To isolate what the faulty session touched, the list can also be filtered by `session_id`; the other filters are `operation`, `api_key_id`, `created_at_gte` and `created_at_lte`.

Next, they pick the ID of the snapshot that preceded the bad write, assign it to `version_id`, and read it:

```python
version = client.beta.memory_stores.memory_versions.retrieve(
    version_id, memory_store_id=store.id
)
print(version.content)
```

Once the text is confirmed, they write it back to the live memory:

```python
client.beta.memory_stores.memories.update(
    mem.id,
    memory_store_id=store.id,
    content=version.content,
)
```

The restoring update is itself a mutation, so it adds one more `"modified"` version. The bad snapshot stays in the history as a record of what happened.